**Everything matches, yet no diagnosis comes back**

Hana runs experiments for a research-assistant product. Between two calls she kept the model, instructions and tool list identical and changed only how tools get chosen. She asked the API to explain the cache behavior, got no clear cause, and her monitoring flagged the call as failed.

In the Claude Messages API, cache diagnostics return `diagnostics.cache_miss_reason` to explain a prompt cache miss. The type `unavailable` means that the API can't give a diagnosis. The request itself was processed normally, so Hana should not count it as a failure.

This type includes requests whose `model`, `system` and `tools` match the previous request's but whose other prompt-affecting parameters, such as `thinking` or `tool_choice`, differ. Her change to `tool_choice` fits that case. When `unavailable` appears, those parameters are worth comparing with the request named by `diagnostics.previous_message_id`.